**Why does my PHP Claude client throw when I give it both a key and a token?**

*I upgraded Anthropic's PHP SDK and my constructor now blows up. It worked for ages with both values.*

In the PHP SDK release for Claude API version `2026-10-21`, `Anthropic\Client` accepts no more than one credential, chosen from `apiKey`, `authToken`, or `credentials`. Supplying two or three throws `\InvalidArgumentException`:

```php
// Throws "Pass at most one of `apiKey`, `authToken`, or `credentials`. Received `apiKey`, `authToken`."
$client = new Client(apiKey: $key, authToken: $token);
```

Older releases accepted that call and sent both values, putting the key in the `X-Api-Key` header and the token in `Authorization`. Decide which credential should authenticate your requests and keep only that argument:

```php
$client = new Client(authToken: $token);
```